When you configure risk detection alert email for self-hosted Claude Managed Agents on Docker Compose or Kubernetes, the values go to two places. The SMTP password alone goes in the server's environment, under the name `CMA_MAIL__PASSWORD`. Everything else, including the SMTP host and port, the sender, the recipients, the sign-in name and the console address, belongs in the settings file. On Kubernetes, those settings sit under `config` in the existing `server` block.